# Planning memo: lowering the cost of ticket triage on the Claude API

Triage tickets are mostly routine, and a small share are hard. The usage logs show wordy visible replies, plus heavy spend on thinking and tool calls. The eval has headroom above our quality bar. Proposed order of work:

**First, shorten the replies.** This is a free win, meaning that it lowers cost without lowering quality. The prompt will show an example of the output shape we want. `max_tokens` serves as a backstop, and a stop-sequence sentinel lets a reply exit early.

**Second, reduce thinking and tool-call spend.** The sequence is fixed. Lower `effort` first. Then check whether a newer model exists in our current tier. Only after that do we drop a model tier, and we sweep effort again on the new model. Each of these steps is a direct capability trade, so we move one notch at a time and measure against the eval.

**Third, test the advisor tool.** A mix of routine cases and a few hard ones matches the pattern of a cheaper driver model that consults an advisor. The open question is gating. Without a cheap signal that says when to consult, the driver is left to recognize hard tickets on its own. We should find out whether any ticket field provides that signal before building this.

**Deciding.** Every configuration we run yields a score and a cost per task. We plot score against cost per task and take the Pareto frontier, the configurations that no other one beats on both measures. The production cutover choice is read from that frontier, using the published bar of around fifty cases and at least five trials per configuration.